"Find change-of-control clauses" is an example workflow run in Claude Managed Agents (beta), an agent-written program executed to check 300 contracts. Its `workflow_run.created` event lists two phases, "Read the contracts" and "Reconcile the findings", and `workflow_run.status_running` follows. While work proceeds, phase events mark each phase and every new thread sends `session.thread_created` with the run's `workflow_run_id`. Then `workflow_run.status_ended` brings `result: {"type": "completed"}`, the agent gives its answer, and `session.status_idle` arrives with `end_turn`.